**Q: I thought the MCP Registry only took npm packages. My server isn't written in JavaScript, so am I out of luck?**

No, npm is just one of the options. The MCP Registry for Model Context Protocol (MCP) servers, currently in preview, supports several package types, and these include npm, PyPI, NuGet and Cargo (Rust).

What changes from one type to the next is how the registry confirms that the package is yours, because each type has its own ownership verification method. With npm, it checks the `mcpName` property in `package.json`. With PyPI and NuGet, it looks for an `mcp-name: $SERVER_NAME` string in the package README. Look up the method for your package type rather than copying the npm steps.